Before every renewal call, an account manager named Kwame opens three tabs: the CRM record, a usage dashboard and an obscure in-house ticket tool. He copies bits from each into a scratch note, and if he asks an assistant for help, he has to explain everything afresh whenever he changes tabs.

Claude in Chrome removes that repetition. This browser extension puts Claude in a Google Chrome sidebar, where it can observe what he is working on. It maintains context as he moves between tabs and tasks, and that makes it well suited to pulling context from niche internal tools, CRMs or dashboards.

Kwame can open the CRM record with the sidebar beside it, move on to the dashboard and then the ticket tool, and ask Claude about the account using the context it has kept from those tabs.